# Worked Example: Reading the Amplify YAML File of the Claude Customer Support Agent

Deploying the Claude Customer Support Agent quickstart (anthropics/claude-quickstarts) on AWS Amplify involves editing a YAML file to contain the following:

```yaml
version: 1
frontend:
  phases:
    preBuild:
      commands:
        - npm ci --cache .npm --prefer-offline
    build:
      commands:
        - npm run build # Next.js build runs first
        - echo "ANTHROPIC_API_KEY=$ANTHROPIC_API_KEY" >> .env
        - echo "KNOWLEDGE_BASE_ID=$KNOWLEDGE_BASE_ID" >> .env
        - echo "BAWS_ACCESS_KEY_ID=$BAWS_ACCESS_KEY_ID" >> .env
        - echo "BAWS_SECRET_ACCESS_KEY=$BAWS_SECRET_ACCESS_KEY" >> .env
  artifacts:
    baseDirectory: .next
    files:
      - "**/*"
  cache:
    paths:
      - .next/cache/**/*
      - .npm/**/*
```

**preBuild.** A single command runs in this phase: `npm ci --cache .npm --prefer-offline`.

**build.** The Next.js build, `npm run build`, comes first. In this project that script builds the full app with both the left and right sidebars by default, and `npm run build:full` is the same command under another name. The development scripts follow the same pattern: `npm run dev` runs the app with both sidebars, and `npm run dev:full` is its equivalent.

Four `echo` lines follow the build. They write `ANTHROPIC_API_KEY`, `KNOWLEDGE_BASE_ID`, `BAWS_ACCESS_KEY_ID` and `BAWS_SECRET_ACCESS_KEY` into `.env`.

**The variable names.** Three of those four names are the ones the README says to add under Amplify's "Advanced settings": `ANTHROPIC_API_KEY`, `BAWS_ACCESS_KEY_ID` and `BAWS_SECRET_ACCESS_KEY`. The "B" at the start of the two AWS keys is deliberate. The README's explanation is that AWS doesn't allow keys in Amplify to start with "AWS".

**artifacts.** The `baseDirectory` is `.next`, and the `files` pattern is `"**/*"`.

**cache.** Two paths are cached, `.next/cache/**/*` and `.npm/**/*`. The second matches the `.npm` directory that the preBuild command passes to `--cache`.